In a release plan for a farm equipment support bot, one line reads "malware check: automatic." The team adds its troubleshooting folders through the Claude Console and assumes that the company's Claude Enterprise scanning setting inspects them on the way in.

Those folders are Agent Skills, and the assumption is wrong. Skill content scanning works on custom Skills in claude.ai and Claude Cowork and doesn't cover the Claude API. Skills uploaded through the Skills API (`/v1/skills`) aren't scanned, and that includes uploads from the Claude Console.

For this API deployment, the plan should rely on two controls: the manual Skill review checklist and version pinning. Scanning has a further exclusion, because it doesn't apply to organizations with certain data handling configurations, such as customer-managed encryption keys (CMEK), zero data retention (ZDR), or HIPAA readiness.